**Community Funding NZ: what the plugin is and what it holds**

Community Funding NZ is a plugin listed in the Claude marketplace. It gives an AI direct access to a free database of more than 380 New Zealand community grant funders, so that the AI can find funders and draft applications. The plugin's maker is All Too Human, which describes itself as a small technology company in Motueka, Te Tauihu, that builds tools for iwi, community groups and local businesses.

The database takes in five kinds of funder that give community grants in New Zealand: councils, community trusts, gaming trusts, foundations and government programmes.

Each funder's entry answers two sets of questions. The first set concerns fit: what the funder funds, where it funds, who is eligible, and what amounts are typical. The second set concerns the application itself: the funder's own priorities and preferred language, the common mistakes that get applications declined, and the documents that are required.

Two further kinds of information are present for some funders only. In many cases, though not all, the entry contains the actual questions on the funder's application form. Funding rounds, with their opening and closing dates, are included where All Too Human has them, so a funder may appear in Community Funding NZ without round dates attached.